A long `if`/`else` chain has grown inside a language-tutoring backend. It converts every Claude Managed Agents session event to its specific kind (agent message, tool use, idle status and so on) just to pull out one identifier for a log line.

Session events in the Java SDK come in several variants, and the `id` field they share is read from the raw JSON value that `_json()` exposes. One piece of code then covers every variant:

```java
import com.anthropic.core.JsonValue;
import java.util.Map;
import java.util.Optional;

Optional<Map<String, JsonValue>> obj = event._json().orElseThrow().asObject();
String id = obj.orElseThrow().get("id").asStringOrThrow();
```

The same two lines work on events listed with `client.beta().sessions().events().list(session.id()).autoPager()` and on events read from the live stream, so they also supply the key for skipping repeats after a reconnect.